**Three statements from Hebbia staff on Claude, annotated**

Hebbia offers an AI platform for analyzing complex documents. Two of its employees explain in Hebbia's Claude customer case study how Claude shapes an analyst's experience.

**Divya Mehta, Product Manager, on when users select Claude**

"Users choose Claude for analysis over technical documents, credit agreements, or legal documents, especially when asking nuanced questions requiring detailed and descriptive answers."

Mehta names three kinds of document and one kind of question. The statement is her report of user preference among Hebbia's customers, and the emphasis falls on nuanced questions where the answer must be detailed and descriptive.

**Divya Mehta on how prompts get written**

"All of our meta-prompting in Hebbia is done using Sonnet."

Sonnet here is Claude Sonnet; Mehta gives no version number. Meta-prompting means writing prompts whose job is to generate other prompts. Through it, Hebbia automatically produces optimal prompts for different types of analysis task. The company's prompt generator was, by Hebbia's description, "largely inspired by the Anthropic prompt generator."

**Raymond Verbeke, Strategy Lead, on the result for analysts**

"Investment analysts who leverage Hebbia love that they no longer need to become prompt engineers thanks to Hebbia's ability to translate natural language into the most performant prompts."

Verbeke describes the user's side of the mechanism that Mehta explains. An analyst states a question in natural language, and Hebbia handles its translation into a prompt. Prompt engineering, the skill of crafting effective instructions for a model, is something that the analyst no longer has to learn.